`src/anthropic/lib/environments` in the anthropic-sdk-python repository holds the source of the Python SDK's self-hosted worker for Claude Managed Agents (beta). The matching directories are `src/lib/environments` in anthropic-sdk-typescript and `lib/environments` in anthropic-sdk-go. All three are on GitHub under the `anthropics` organization, and they serve as references when you write a custom worker against the Environments Work endpoints.